An Anthropic engineer preparing a hook example for claude-code-playground has checked her work on her laptop and got a clean result. She wants to know whether the automated checks on her pull request will repeat that test or look for something more.

They do both. In the private source repository, where staff add new entries, the third step is to run the repository's pre-flight scan locally. CI, the automated checking in that private repository, runs the same pre-flight scan on every pull request and adds a secret scan. A clean local run therefore covers only one of the two scans that CI performs. CONTRIBUTING.md describes these scans as belonging to the private repository, and the local run remains a listed step even though CI repeats it.